**The response `id` on a streamed message thread**

The response `id` links one turn of a message thread to the next. Message threads are a Claude API beta that holds a conversation on the server for a short time, so later turns carry just the new messages. With streaming, the `id` is delivered in the `message_start` event. Store it there, but use it only once `message_stop` has arrived:

```json
"thread": {"type": "continue", "previous_message_id": "<previous id>"}
```

Sent any sooner, this request can come back as a 404, because a previous response that is still generating is one cause of `thread_not_found`.